**Q: How does the Anthropic Java SDK know to talk to Bedrock, Foundry or Google Cloud? I can't find a "provider" setting anywhere.**

The platform is chosen through a `Backend` object. Each supported cloud platform ships as its own dependency containing a platform-specific `Backend` implementation. Add that artifact next to the base `anthropic-java` dependency, using the same version for both, then hand the backend to `.backend()` on `AnthropicOkHttpClient.builder()`. With Microsoft Foundry as the example:

```kotlin
implementation("com.anthropic:anthropic-java:3.27.0")
implementation("com.anthropic:anthropic-java-foundry:3.27.0")
```

```java
AnthropicClient client = AnthropicOkHttpClient.builder()
    .backend(FoundryBackend.fromEnv())
    .build();
```

Keep `anthropic-java` in the build, since it is what provides `AnthropicOkHttpClient`. For a different platform, change the add-on artifact and the backend class; the pattern stays the same.